`connector_requests_opted_in` is an update type in the `updates` array of a `ClaudeOrganizationSettingsUpdated` activity, returned by the Claude Compliance API at `GET /v1/compliance/activities`. It records a change to the organization's opt-in to connector requests, the feature that lets members ask the organization's owners to add a connector. Its values are optional booleans that can be null, and a null `previous_value` means the organization had never opted in or out.

```json
{
  "type": "connector_requests_opted_in",
  "previous_value": null,
  "current_value": true
}
```